**Is there a Claude skill for building on Zoom's Video SDK in C++ on Windows?**

Yes. The partner-built Zoom plugin in Anthropic's knowledge-work-plugins repository on GitHub includes a skill named `video-sdk/windows`, which gives guidance for developing with the Zoom Video SDK for Windows in C++. Its front matter sets `user-invocable: false` and lists five trigger phrases:

```yaml
name: video-sdk/windows
user-invocable: false
triggers:
  - "video sdk windows"
  - "windows video sdk"
  - "video sdk raw data windows"
  - "windows custom video"
  - "c++ video sdk"
```

The file lives at `partner-built/zoom-plugin/skills/video-sdk/windows/SKILL.md`. The plugin around it is meant for planning, building and debugging Zoom integrations.